**Q: First week with Ruby and Claude Managed Agents! The stream throws lots of event types at me, and all I want on screen is what the agent says. Which ones do I print?**

A: Print the `:"agent.message"` events. Each one has an `event.content` list of blocks, and each block exposes its words as `block.text`. Types that you don't handle can drop into an `else` branch and be ignored.

```ruby
stream = client.beta.sessions.events.stream_events(session.id)

stream.each do |event|
  case event.type
  in :"agent.message"
    event.content.each { |block| print block.text }
  in :"session.status_idle"
    break unless event.stop_reason.type == :requires_action
  in :"session.status_terminated"
    break
  else
    # ignore other event types
  end
end
```

The type is a Symbol, so keep the leading colon. If your permission policy can pause tool calls, add a branch that answers them as well.